The `tool_choice` parameter (`toolChoice` in Java and PHP, `ToolChoice` in C# and Go) can't be used to force tool use on Claude Sonnet 5.6. A value of type `any` or `tool` produces a 400 error, and the token counting endpoint rejects it the same way:

```text
tool_choice: type "tool" and "any" are not supported for this model.
```

This breaks code that migrates from Claude Sonnet 5, Sonnet 4.6, Sonnet 4.5, Sonnet 4, Haiku 5.5 or Haiku 4.5.